SSH sessions are one of the environments available in the Code tab of Claude Desktop, the tab that holds Claude Code. In an SSH session, Claude Code runs on a remote machine, and the desktop app on the user's computer acts as the interface to it. The arrangement is useful for a codebase that lives on a cloud VM, in a dev container, or on a server with specific hardware or dependencies.